**Limiting a JSON value to a fixed list of options**

Consider a ticket sorter that needs JSON from Claude with a category drawn from a short list, on a model such as `claude-opus-5-6` that returns a 400 error for a prefill (a final `assistant` message written by the developer). The Messages API request should finish with a `user` message, and a schema should define the JSON. Listing the permitted categories in an `enum` holds the value to those options, with capitalization as the exception on Claude 5.5 and earlier models. The feature that makes the response obey the schema is structured outputs.